**Q: When Claude answers with a Wolfram Alpha tool, can the reader tell where the numbers came from?**

They could in the population example of the Claude Cookbook recipe "Using the Wolfram Alpha LLM API as a tool with Claude", published April 3, 2024. That recipe calls Claude through the Anthropic Python SDK, with `claude-haiku-5-5` set as the model in its code. Claude's final answer credited the tool in its opening words: "According to Wolfram Alpha, the 5 largest countries in the world by population are:". The figures that followed matched those the `wolfram_alpha` tool had returned, such as 1.43 billion for India, 340 million for the United States and 241 million for Pakistan. The recipe's prompt told Claude to use the Wolfram Alpha tool but did not ask for that attribution, so it is an observed result of this example.